A developer writing a script that walks through a board-game rulebook wants a log line whenever a turn stops matching the previous request's prompt prefix. Cache diagnostics on the Claude API supplies the reason. This loop uses the Python SDK with `claude-opus-5-6`:

```python
client = anthropic.Anthropic()
SYSTEM = "You explain this rulebook. <document>...</document>"
messages = []
prev_id = None

for question in ["Explain setup.", "Now scoring."]:
    messages.append({"role": "user", "content": question})
    response = client.beta.messages.create(
        model="claude-opus-5-6",
        max_tokens=1024,
        cache_control={"type": "ephemeral"},
        system=SYSTEM,
        messages=messages,
        diagnostics={"previous_message_id": prev_id},
    )
    if (
        response.diagnostics is not None
        and response.diagnostics.cache_miss_reason is not None
    ):
        print(response.diagnostics.cache_miss_reason.type)
    messages.append({"role": "assistant", "content": response.content})
    prev_id = response.id
```

`prev_id` begins as `None`, which opts in without an earlier response to compare. Both `None` checks come before reading `type`, because either level can be empty. After each call, the script appends the assistant's `content` to the history and saves `response.id` so that the next request is compared with this one.